Adjusting an app's colors with sliders and presets instead of words, and tuning motion physics with adjustable controls in a subway-times app, were two things Anthropic designer Nate Parrott set up in his own work, according to his July 24, 2026 article. With two teammates he had also been riffing on a new editor design, which he said would not ship as-is but helped them explore what the product could become. All three projects were made in Claude Design, and the editor being redesigned was its own.